An in-depth report that pulls together material from many places, some on the web and some in a user's own integrations (connected services), is the output of Claude's research feature. Updating an outdated internal document with info from the web is one task of this kind. Claude's web search serves simpler factual queries, while synthesis across multiple sources is the job of research.